# Decision guide: granting Claude Code access to another directory

**First, check whether you need a grant.** If you launch Claude Code from the repository root of one large tree, it reaches every file already and you can stop here. You need a grant when you launch from a subdirectory or when the task spans multiple checkouts. The options below work for a sibling package and for a separately checked-out repository alike.

**Second, decide who needs the access and for how long.**

| Need | Choice |
| :- | :- |
| Everyone who works in this area uses the same siblings | Commit `additionalDirectories` to `.claude/settings.json` |
| A personal selection or one-off access | Put `additionalDirectories` in `.claude/settings.local.json`, or pass `--add-dir` at launch |

The `--add-dir` flag grants access at runtime and leaves your settings files untouched:

```bash
claude --add-dir ../shared
```

The `/add-dir` command is another way to add a directory.

**Third, decide what should load from the directory.** All of these methods allow reading and editing, but they differ in the instructions that come along.

- With the `additionalDirectories` setting, the directory's CLAUDE.md and `.claude/rules/` files stay unloaded. Its skills load on two conditions: the setting sits in `.claude/settings.local.json`, and Claude Code is v2.1.349 or later.
- With `--add-dir` or `/add-dir`, the directory's skills load. Its CLAUDE.md and rules files load only if the `CLAUDE_CODE_ADDITIONAL_DIRECTORIES_CLAUDE_MD` environment variable is set.

A team that commits the setting therefore shares file access to the siblings. A developer who also wants a sibling's skills uses the flag, the command, or the local settings file on a qualifying version.